**`payment_method_removed` and `payment_method_updated`**

`payment_method_removed` and `payment_method_updated` are two activity types that the Claude API returns from `GET /v1/compliance/activities`, its feed of compliance activities, for payment method changes. `payment_method_removed` means that a saved payment method was removed from the organization. `payment_method_updated` means that the organization's default payment method was updated. Each record carries an `actor` along with optional `id`, `created_at`, `organization_id` and `organization_uuid` fields.